**Q: My Claude project is showing a list of suggestions and none of them are running. How do I get them going?**

You're looking at the **Suggested threads** list. In Claude Projects (public beta on Pro, Max, Ultra, Team, and Enterprise plans), Claude sometimes proposes threads instead of starting them, a thread being what carries out one task in the project.

To start just one, click the arrow on that suggestion. When several are listed, a button under the list starts all of them. You can also ask Claude to propose threads before starting them, which is recommended while a project is new.